A flight school's ground-training portal, written in Java, will let student pilots ask Claude about the aircraft handbook. The developer has seen older snippets that attach a special header before uploading any document, and she wonders whether her new code needs it too.

It does not. The Claude Files API, which uploads a file so that a message can reference it by ID, is out of beta in the Java SDK. She reaches it through `client.files()` and sends no beta header. The one condition is the SDK version: this route needs Java SDK 2.56.0 or later, so she checks the dependency in her build first.

```java
FileMetadata meta = client.files().upload(
    FileUploadParams.builder()
        .file(Paths.get("/path/to/doc.pdf"))
        .build());
```

The header in those older snippets is `files-api-2025-04-14`. Code that still sends it can be migrated off it.